The Claude marketplace listing for Perspective AI, a connector for AI-moderated customer interviews, includes three typical uses tied to scores, launches and leads. The first is follow-up with NPS detractors and passives that explains the score. Another is testing concepts and pricing before launch. The last is conversational intake, which qualifies leads instead of collecting form fields.